**The `id` field beside `skills` when resuming**

`id` is the field of the Claude Messages API `container` parameter that names an existing container to reuse. After a `pause_turn` stop reason (a paused, long-running Agent Skill operation), it goes in the same object as the `skills` list. In the Python SDK:

```python
container={
    "id": response.container.id,
    "skills": [
        {
            "type": "custom",
            "skill_id": "skill_01AbCdEfGhIjKlMnOpQrStUv",
            "version": "latest",
        }
    ],
},
```

Omitting `id` sends the follow-up request to a new container, and whatever files Claude made earlier in the turn are lost.